**Does my prompt cache carry over when I retry a refusal on another model?**

*Question:* I use prompt caching with a long prompt on the Claude API. When one model refuses and my code retries on a second model, I expected the cached prompt to be reused. Is it?

**Answer:** No, the cache starts cold on that retry. Resending a request after `stop_reason: "refusal"` writes the prompt to the second model's cache, and that write has a cost. A fallback from `claude-haiku-5-5` to `claude-sonnet-5-5`, for example, writes to the cache of Claude Sonnet 5.5.

Fallback credit is the way around the charge, under one condition: it applies on models that return a token. On those models, redeem the fallback credit to avoid paying for that cache write.